**For tighter control, can I skip `allow_package_managers` and allowlist only the npm registry host, while still using `packages` in my Claude Managed Agents environment?**

No. When the environment's networking type is `limited` (deny-by-default), using `packages` requires `allow_package_managers: true`. Without it, the request fails with a 400. Listing the registry's hostname in `allowed_hosts` is not enough, however accurately you write the entry.

The flag defaults to `false`, so set it explicitly:

```json
{
  "networking": {
    "type": "limited",
    "allow_package_managers": true
  }
}
```

With that flag on, registries such as PyPI and npm are permitted. `allowed_hosts` remains the place for other hosts the container needs, such as your own API.